A valuation reviewer is checking a peer comparison before it goes to an investment committee. She clicks on a typed-in EBITDA figure and wants to know where it came from, and whether a typed number belongs there at all.

Under the comps-analysis skill in Anthropic's anthropics/financial-services repository, which teaches Claude to build comparable company analyses, a hardcoded value (a number entered directly rather than calculated by a formula) is allowed only for raw input data such as revenue, EBITDA and share price. Every one of those inputs gets a cell comment with its source. EBITDA is therefore a legitimate typed entry, and the reviewer should find a comment on that cell saying where the figure came from. Derived values such as margins, multiples and statistics must instead be Excel formulas that reference the input cells.